An old scanned layout is all a job-shop owner has. One machine name runs sideways, another is half hidden under a dimension line, and she does not want either tied to the wrong equipment. When it reads a floor plan, the daily-production-report skill in Claude for Manufacturing gives every label a read mark, either `clear` or `unsure`. A label is `unsure` when it is small, rotated, overlapped, cut off or low-contrast, so her sideways and overlapped names both qualify. The skill tells Claude never to propose an asset (a machine record in the plant's data) from an `unsure` label. Claude quotes what it read, with a question mark, and asks her to correct it.